Lacuna Research, a Claude marketplace connector for machine learning and AI literature search, has 13 tools. One is a search tool, `search_lacuna`. The other twelve have names beginning with `get_`: `get_paper`, `get_resource`, `get_hypothesis`, `get_direction`, `get_direction_papers`, `get_author_context`, `get_author_directions`, `get_author_neighbors`, `get_author_papers`, `get_institution_authors`, `get_institution_context` and `get_venue_context`. All of them are read-only.